`terraform init` selects the newest release of the Anthropic Terraform provider and writes its choice to `.terraform.lock.hcl`. Commit that file to version control, and every machine working from the configuration uses the recorded release. It stays pinned until someone runs the upgrade command:

```bash
terraform init -upgrade
```